A team lead at a billing company would like five colleagues to query one shared set of agreements, straight from the online system where the company stores them. The Contract Reasoning skill in Anthropic's Claude for Healthcare plugin doesn't work that way yet. Its README describes it as "single-user, local-only" today. The contracts must be on the local filesystem, on the same machine as the skill's documents server, the local program that extracts text and holds the database. The README lists MCP connectors and other data-access patterns as planned. For now, a colleague who wants to ask questions copies the contract files to his own machine, places them in a folder such as `corpora/mycontracts`, and runs `/contracts` in Claude Code from that project directory.